# Questions and answers for Safety Case reviewers

These answers apply to workspaces that use Enterprise Frontier Safeguards (EFS, in beta) on Claude Models on Google Cloud (Anthropic managed).

**Who reviews activity once EFS is on?**
Your team reviews the Safety Cases that Anthropic sends. Anthropic Human Review is the review of prompts and responses by a small, specialized team at Anthropic. Once it is off and the change has taken effect, that team no longer reviews the workspace's new prompts and responses.

**When does it go off?**
The Claude Console turns it off when an admin saves or creates the workspace with your bucket.

**Can an EFS workspace keep Anthropic Human Review on?**
No. It is always off with EFS.

**How long do we have to respond to a Safety Case?**
You have 7 days. The period begins when Anthropic sends the case, so time passes even if nobody on your team has noticed it. Monitor your bucket for that reason.

**Why might a request have no Transcript?**
One cause is the Compliance API having been off when the request was sent. Such requests might not have a Transcript, and turning the Compliance API on afterward might not supply one. Confirm that it's on before the workspace receives requests, and leave it on.

**Where do we check that?**
Look for the **Compliance API** toggle on the Claude Console's Compliance page, at platform.claude.com/data-controls/compliance. During setup, open that page in another tab so that you stay on the Data retention page until the final save.